Materiality thresholds, house format preferences and diligence structure for a corporate-legal tabular review come from the team's practice profile, kept at `~/.claude/plugins/config/claude-for-legal/corporate-legal/CLAUDE.md`. Deal-specific background lives beside it in `deals/[code]/deal-context.md` and is read only when a particular deal is being worked. Column definitions from earlier work are picked up from `.review-schema.yaml` where the user has one. Loading these three sources is what the `tabular-review` skill in Anthropic's `claude-for-legal` repository tells Claude to do.